**Q: I'm hesitant to switch off Claude in Academy because I assume it locks my team out of the courses and their badges. Does it?**

No. Claude in Academy is the Team and Enterprise organization setting that governs only whether your users can use Claude while learning in Claude Academy. With it off, they lose the Claude-powered features: Ask Claude, Chat with Claude, Visualize, Quiz me, and Knowledge checks.

Access to Claude Academy itself continues. Your users can still sign in, take courses, and earn completion badges. An Owner or Primary Owner can therefore leave the setting off while the team keeps working through its courses, and can change the setting at any time.